An internal server that accepts requests without OAuth isn't ready to be added as a connector through a tunnel, and the same goes for one that uses a transport other than Streamable HTTP or exceeds the limits for MCP servers. Requiring OAuth, using Streamable HTTP and staying within those limits are the MCP server prerequisites for Claude Enterprise MCP tunnels, and every server behind the tunnel must satisfy them.